The Claude in Chrome extension, which puts Claude in a browser side panel, produces three kinds of conversation that the Compliance API (Claude Enterprise) returns from different endpoints. Conversations run on the user's machine, in the classic side panel or from a scheduled shortcut (a saved prompt that runs on a schedule), come from the local session endpoints as `claude_in_chrome`. Those run as Cowork sessions in the cloud come from the remote session endpoints as `cowork_remote`. Chats in the unified Claude experience come from the chat endpoints. One organization can have several kinds, so export all three.